Don't assume that traffic stays on the old install until you remove it, or that it all shifts to the new install once that one connects. On an MCP tunnel in Claude Enterprise, any request can go to either install for as long as both are connected. The tunnel limits take both installs into account as well. These two effects belong to the overlap period of a certificate option change, in which a second install replaces the running one.